Duplicate tools are the problem to avoid when an older Beautiful.ai connector is still connected and a newer presentation plugin is added. The remedy given in the Claude marketplace listing on claude.com is to disconnect the old connector. This advice appears in the listing for the new Beautiful.ai plugin, which builds and edits decks with the user in the chat.